**My client wrapper attaches context editing settings to every call. Will that interfere when I ask Claude for a summary?**

Yes. Context editing and threshold compaction are configured through the `context_management` field, and the Messages API doesn't allow that field on the same request as `compaction`, the parameter for on-demand compaction (beta, header `compact-2026-09-04`). Have the wrapper drop `context_management` whenever it adds this:

```json
{
  "compaction": {"type": "summarize"}
}
```

The SDK tool runner handles this itself: it omits `context_management` when it builds a compaction request, although it can't compact while that field contains a compaction edit. Also note that threshold compaction (`compact_20260112`) can't run on later requests that carry the signed block.